`extraKnownMarketplaces` is a Claude Code setting that, when placed in managed settings (the organization-wide policy configuration), gives developers a plugin marketplace with no manual setup on their part. For a marketplace on GitHub Enterprise Server (GHES), available to Team and Enterprise plans, the entry must hold a full git URL, because the `owner/repo` shorthand resolves to github.com. HTTPS is the preferred form, since SSH clones fail on machines that don't already trust the GHES host key.